Whether or not a second tunnel was involved, the cleanup after fixing a Claude Enterprise MCP tunnel's domain or ID never skips its first step. Every setup token you got for the correct tunnel must end up revoked. Ask an Owner or Primary Owner to do it in claude.ai; a token that was revoked earlier needs no further action. The Owner finds them on the correct tunnel's page, under **Setup tokens**. For research preview tunnels, release 3.0.0 is the earliest to which this procedure applies.